**Incident review: agent output that vanished from a Managed Agents dashboard**

*Symptom.* A Python dashboard displayed a long-running Claude Managed Agents session (beta API, `client.beta.sessions`) by reading its Server-Sent Events stream, `GET /v1/sessions/{id}/events/stream`. One afternoon the transcript skipped from the middle of one task to the middle of the next.

*Cause.* An httpx read timeout closed the connection, and the dashboard responded by opening a new stream and carrying on. The session stream does not replay anything. A reconnected client receives only the events emitted after it reconnects, so whatever the agent produced while the connection was down never came through the stream. A brief network blip has the same effect.

*Fix.* The dashboard now uses the consolidation pattern on every connection, the first one included. It opens the stream, then lists the session's history to cover the gap, then handles history before live events, using event IDs to drop duplicates:

```python
def connect_with_consolidation(client, session_id):
    stream = client.beta.sessions.events.stream(session_id=session_id)
    history = client.beta.sessions.events.list(session_id=session_id)

    seen = set()
    for ev in history:
        if not ev.processed_at:
            continue  # queued; it will come through the stream
        seen.add(ev.id)
        yield ev
    for ev in stream:
        if ev.id not in seen:
            seen.add(ev.id)
            yield ev
```

*Why the stream opens first.* With the stream already open during the history fetch, the two sources overlap. An event emitted around that moment may show up in both places, and the `seen` set lets it through only once. If the list call ran first, an event emitted between that call and the opening of the stream would be in neither result.